`tool_result` blocks must be the only content in a reply to a Claude Opus 5.6 response that calls server tools and client tools together. If the reply includes anything else, the Messages API request returns a 400 error. Claude Opus 5.6 makes these combined calls more often than Claude Opus 5.5 does, so the application's tool loop deserves a check during migration.